What a member's spend limit falls back to after an automatic raise depends on what existed before the raise. A member who already had a per-user limit gets the earlier amount back. For a member with no per-user limit in that period, the raised limit is removed, so any inherited limit takes effect again, and this case is marked with type `inherited`. The beta Claude API endpoint `GET /v1/organizations/spend_limits/effective`, for Claude Enterprise organizations only, reports the outcome in the `reverts_to` field of `auto_raise`.